On data handling, adaptive thinking has two eligibilities on Claude Platform. It is eligible for HIPAA readiness, and it is eligible for zero data retention, with restrictions that apply to Covered Models. The applicable endpoint is `/v1/messages`. The feature, in which Claude determines for each request whether to think and for how long, is available on select models and not on every model.